# Worked example: two waiting calls in one turn

This walkthrough follows one possible run of a thread in a Claude Managed Agents session with async tools (beta, header `managed-agents-2026-04-01`). The agent starts scripts, which make tool calls, and some calls wait on the developer for an answer.

**Step 1.** The agent's response only starts scripts A and B, so the agent waits, as it also does after a response with no tool use. Had the response been cut off, or had a script failed to start, the agent would have continued immediately.

**Step 2.** Each script makes a custom tool call that your code must answer. Nothing else can continue, so the thread goes idle with `requires_action`, and `stop_reason.event_ids` names both calls.

**Step 3.** You answer A's call. That single answer can move the thread to `running` although B's call is unanswered. An accepted message, a message from inside the session, or an update removing a waiting call's tool could do the same. Here the thread goes idle again with no response from the agent.

**Step 4.** You answer B's call, the last one waiting, and the thread goes to `running`. B gives output, which ends the agent's wait. A script ending or a message arriving also ends a wait, and a call becoming an MCP Task can.

**Step 5.** You send a message while both scripts are open. When the agent reads it, it continues the existing turn, and turn limits keep counting. Without a stop, the turn lasts until no script is open.

**Step 6.** Both scripts end, and the agent waits with nothing left to read. The thread goes idle with `end_turn`, the same stop reason that an interrupt from you produces.